A tutoring company saves student conversations in its database. A sister team wants to resume those sessions using its own, unrelated Anthropic account. The saved histories include Claude Fable 5.2's `thinking` blocks, which hold the model's reasoning from earlier turns, and the team expects that reasoning to travel along.

It won't. When a request carries Claude Fable 5.2 thinking blocks produced under a different account, the API drops them, so the resumed session proceeds without that reasoning.

To preserve it, send each stored conversation back through the account that originally generated it, or through an account linked to that one. For the tutoring company, this means knowing which account produced each session and routing the replay to `claude-fable-5-2` accordingly. The same rule holds for Claude Mythos 5.2 thinking blocks.